A travel agency's agent assembles group trips, and bookings need an employee's sign-off. The developer built the approval screen as a strict queue, assuming that everything freezes at the first pending booking and that approvals take effect in order. The logs show otherwise: the agent kept researching hotels, and a bus reservation approved later started while the flight request was unanswered.

This is expected in a Claude Managed Agents (beta) session with async tools. The agent's other work can continue while a call waits for confirmation, and a call that the application allows can start while an earlier call still waits.

The screen should therefore track each waiting call separately by its tool-use event ID. Each is answered with its own `user.tool_confirmation`, carrying that ID in `tool_use_id` and a `result` of `"allow"` or `"deny"`. If the bus depends on the flight, the employee holds that approval back.